**Cutover from Claude Opus 5.5 to Claude Fable 5.2 is scheduled for next week. Capacity-wise, anything to verify?**

Check your rate limits before you move production traffic. Two things differ. First, Claude Fable 5.2 has a rate limit that is separate from Claude Opus 5.5's, so the allowance you use for `claude-opus-5-5` today isn't the one that governs `claude-fable-5-2`. Second, the token limits for Claude Fable 5.2 are lower at each tier, so staying on the same tier still leaves you with less token capacity than Claude Opus 5.5 gave you.

Compare your current Claude Opus 5.5 token usage with the Claude Fable 5.2 limits for your tier, and do it ahead of the cutover rather than after.